**Gateway authentication for a Claude Desktop on 3P proof of concept**

For a proof of concept, or when the LLM gateway already hands out one key per team, Claude Desktop on third-party (3P) offers a credential that requires nothing to be prepared on the devices. It is created in the self-hosted gateway itself. The thing to weigh is that it is a long-lived secret that travels inside the managed profile. This option is the static API key, delivered through the `inferenceGatewayApiKey` setting.